An agency builds booking assistants for a dozen escape rooms, all from one long prompt template. On Microsoft Foundry it gives each client a separate workspace, and it expects the first client's traffic to make the template cheaper for the rest. That saving never appears.

Claude prompt caching reuses a processed prompt prefix only within fixed boundaries, and those depend on the platform:

- Everywhere, different organizations never share caches, even with identical prompts.
- On the Claude API, Claude Platform on AWS and Microsoft Foundry, caches are also isolated between workspaces, so each workspace builds its own.
- On Amazon Bedrock and Claude Models on Google Cloud (Google managed), caches are isolated by organization only.

The agency should therefore plan on a separate cache for every Foundry workspace. A client that later runs the template under its own organization starts a new cache on any platform.